# Design note: letting Claude babysit its own pull requests

**Goal.** When Claude opens a pull request (PR), it should carry that PR as far as it can, stopping at human approval.

**Mechanism.** The fix loop, in which Claude addresses a review comment and pushes the change, runs through the claude-code-action. We wrap that loop in a custom slash command that:

1. sweeps the PR for unresolved review comments and failing checks,
2. addresses them,
3. pushes the fixes,

and continues until the PR is green and waiting only on code owner approval.

**Where it runs.** The claude-code-action runs in our own CI. It is the option over the managed Code Review service for teams that need control of the pipeline or want API calls to pass through their own cloud agreement, with model calls sent through Amazon Bedrock, Google Cloud's Vertex AI, or Microsoft Foundry where needed.

**Separation of duties.** Claude writes and fixes the code here, so the approval has to come from a person, and that holds only if branch protection enforces it. Requiring a count of approvals falls short, since GitHub can count an approving review from a bot. The settings are:

- review from code owners is required
- every path has an owner, and each owner is a person
- approvals are dismissed when new commits are pushed
- bypass is turned off
- code owners' credentials are kept away from agents

With these in place, a human approves, informed by Claude's findings.

**Audit trail.** The review policy in `REVIEW.md` applies to all PRs, including those Claude opened. Findings, fixes, ratings and approvals are logged in the PR history, which makes the PR the audit record.